One shared function in a municipal library's software is supposed to catch every declined Claude request. The library catalogs donated books in bulk, offers an ongoing reading-advice chat, and has an agent that assembles reading lists. The function was written against one plain request and reply, and the maintainer is unsure whether it covers the rest.

A declined request produces a refusal, and on Claude Platform code can meet one in batches, threads, compaction and Managed Agents. How a refusal shows is specified for each of these four features.

The maintainer starts with an inventory of which of the four the library's code uses. For each one on the list, he looks up how a refusal shows in that feature and writes detection code to match. He also gives each feature its own test, so that the bulk job, the chat and the agent are checked independently.